Suppose a support engineer wants to collapse seven cooperating agents into one and cannot tell which of them should survive as the center. The audit of 2026-10-08 recorded in the support-desk example of anthropics/single-agent-loop-kit faced the same choice and picked the router, the agent that hands requests out to specialists. Its verdict was "main", given with high confidence.

The plan's reason fits in one sentence: "It sees every request and already writes the final reply; it becomes the single loop." As evidence it cites `app/orchestrator.py:65-92` and `router.md:3,25`. The other six agents in the example (orders, shipping, returns, account, diagnostics and claims) received merge, fold, as-tool or keep verdicts instead.